Wiring up Smart Summary, Zoom's AI-generated meeting summary, takes three steps in the Zoom plugin's complete example for the Zoom Meeting SDK for Windows, found in Anthropic's knowledge-work-plugins repository. The code obtains the controller with `GetMeetingAICompanionController()`, asks it for the helper with `GetMeetingAICompanionSmartSummaryHelper()`, and passes `SetEvent` a handler that implements `IMeetingAICompanionSmartSummaryHelperEvent`. A null controller or a null helper ends setup early with a return value of false. These steps make up `Initialize(IMeetingService*)` in the class `SmartSummaryManager`.

```cpp
m_summaryHelper = m_aiCtrl->GetMeetingAICompanionSmartSummaryHelper();
if (!m_summaryHelper) return false;

m_handler.m_manager = this;
m_summaryHelper->SetEvent(&m_handler);
```